REVIEW.md, the code review guide in anthropics/anthropic-sdk-ruby (the Anthropic SDK for Ruby), compares a pull request (PR) against what it claims to do. Reviewers report as Important any new public name, parameter or option that the PR description does not list. They also report as Important a behavior change that still applies when the PR's feature is switched off.